A garden center manager sees sales fall in late autumn and asks which earlier period makes a fair comparison. The statistical-analysis skill, found in the Data Analyst plugin of Anthropic's knowledge-work-plugins repository, lists four period-over-period comparisons. Week-over-week (WoW) compares a day to the same day last week. Month-over-month (MoM) is described as "Compare to same month prior." Year-over-year (YoY) is what the skill calls the gold standard for seasonal businesses. Same-day-last-year compares one specific calendar day. Because a garden center's trade follows the seasons, year-over-year is the comparison that suits his autumn question. To judge this Saturday against last Saturday he would use week-over-week, and to check a single date such as the first of May he would use same-day-last-year.